**Q: Two leftovers in our Managed Agents cleanup: a self-hosted worker running inside the `limited` cloud sandbox, and a script there that saves vault credentials. Where do they go?**

Both go on systems you operate. In Claude Managed Agents (beta), the fix for calls from a self-hosted worker is to run that worker on your own infrastructure. The script that saves vault credentials falls into the catch-all group, which you run from your own machine, from CI or from your servers. That group covers every call to be moved that has no more specific replacement. The specific ones are custom tools, for results the agent needs during the session, and multiagent orchestration, for passing work between agents that can run in the session's organization and safely share a sandbox.